Work that has not been written anywhere disappears if a session ends while the advisor model is still responding, and an advisor call does take time. A finished fix should therefore be written to its file, saved or committed before the final review is requested. A Claude Haiku 4.5 executor, the model carrying out the task, gets this save-then-consult instruction for the Claude API's advisor tool (beta) from Anthropic's alternative system prompt for Haiku, which is designed for workloads made up mostly of coding or write tasks.